Only web search is declared in a salary-benchmarking app's Python loop, so the developer is surprised that some Claude API responses include a `container` and has been ignoring it.

A container is the sandbox where code execution runs, and the dynamic filtering done by the web tools counts as code execution. Once any response has a `container`, a manual loop should send the last `container.id` it received as `container` on every later request. A later response may have no `container`; keep the stored ID in that case.

```python
if response.container:
    container_id = response.container.id

response = client.messages.create(
    model="claude-opus-5-6", max_tokens=16000,
    messages=messages, tools=tools, container=container_id,
)
```

Without the ID, a turn resumed after `pause_turn` runs in a new container, and files written before the pause are gone. With Skills, send `container={"id": <id>, "skills": [...]}`.